An export that must track every user's new chats, newly added messages, and claude.ai deletions does not need a list of users to begin. A Claude Enterprise organization can capture all three in one paginated loop over the Compliance API's List chats endpoint by sorting on last update time and applying no user filter. In parameter terms, the recommended request sets `order_by=updated_at` and omits `user_ids[]`, which leaves the default organization-wide scope covering all chats available to the key.